Providers, as defined in Anthropic's Consumer Terms of Service, include Anthropic's affiliates, licensors, distributors, and service providers. The update effective April 15, 2024 clarified that these Providers are intended third-party beneficiaries of specified disclaimers and limitations of liability. The clarification was limited to the specified provisions, which can be checked in the full updated Terms of Service.